Both Google Cloud offerings, Claude Models on Google Cloud (Google managed) and Claude Models on Google Cloud (Anthropic managed), can stream a summary of Claude's thinking ahead of the answer with stable status. The same holds for Amazon Bedrock, Amazon Bedrock (bedrock-runtime), Claude Platform on AWS, Microsoft Foundry and the Claude API. That makes seven platforms, none of them in beta, for the feature named streaming thinking summaries.